# Review comments: a router that sends one agent's turns to different models

The pull request adds a router to an agent on the Claude API. It picks among Opus and Sonnet versions per turn and reuses one tool list and one conversation history. Four changes are requested.

**Forced tool use.** The router sets `tool_choice` to force a tool call on the first turn. That pattern comes from code written for Claude Opus 5 and Claude Sonnet 5. Claude Opus 5.5 and Claude Sonnet 5.5 answer a forced `tool_choice` with a 400, so those routes must drop it.

**Computer use tool.** The shared list contains `computer_20251124`. Opus 5.5 needs the `computer_toolset_20260801` toolset for computer use, and Sonnet 5.5 needs it on the Claude API and Google Cloud. Claude Opus 5.6 and Claude Sonnet 5.6 do not support `computer_20251124` on any platform, and Amazon Bedrock is no exception.

**Advisor pairing.** The advisor tool lets the executing model consult another model. The config names Claude Opus 4.8 as advisor for every route. With Sonnet 5.5 (the previous Sonnet, still served), the tool rejects Opus 4.8, Claude Opus 4.7 and Sonnet 5 as advisors.

**Shared history.** The router replays thinking blocks, the reasoning blocks from earlier responses, to whichever model comes next. On Opus 5.5 and Sonnet 5.5 these blocks are tied to the model and the conversation. Blocks from Opus 5.6 and Sonnet 5.6 do not carry to earlier models, and they work only in the account that produced them or one linked to it. The router also rewrites old turns to save space, and both 5.6 models enforce the history-editing check for every account.